**My use case really can't be done without some state. Did the stateless MCP proposal ban that outright?**

It did not. SEP-2575, "Make MCP Stateless", created on 2025-06-18, included two fallbacks in its design principles for the Model Context Protocol (MCP). When a fully stateless exchange is not practical, the preferred option is state references: a reference to the state should be passed in every request. The final option has a higher bar. Stateful logic and long-lived streaming connections should be accepted only when no simpler alternative exists to solve a critical use case. Following that order, first ask whether passing a reference in each request meets your need, and consider a long-lived stateful connection only if it does not.